"Let it double-check with a copy of itself" was the plan for a laundromat chain's machine-repair dispatcher running on Claude Haiku 4.5. The developer named the same model as both worker and reviewer, and the Messages API answered with a `400 invalid_request_error` naming the pair.

With the beta advisor tool (`advisor_20260301`), the executor model and the advisor model it consults must form a valid pair. Claude Haiku 4.5 is not on its own list of accepted advisors. The only Haiku advisor it accepts is Claude Haiku 5.5 (`claude-haiku-5-5`). Four Sonnet models also qualify: `claude-sonnet-5-6`, `claude-sonnet-5-5`, `claude-sonnet-5` and `claude-sonnet-4-6`. The fix is to keep `claude-haiku-4-5-20251001` as the request's top-level `model` and put one of those five identifiers in the `model` field inside the tool definition.